An escape room studio uses Claude to draft puzzle storylines, and darker themes sometimes get refused and resent to a second model. The lead developer wants a short code review checklist for keeping those resends cheap. Claude Platform's fallback credit (beta) bills a retry's previously cached tokens at the fallback model's cache read price, and four habits control the spend:

1. Send the beta `fallback-credit-2026-07-01` on every request that might be refused, because only those refusals carry a credit token.
2. Retry within 5 minutes. An expired token means paying the cache write price.
3. Continue from the partial response where possible. The fallback model writes only the rest, and finished server tools aren't billed again.
4. Watch best-effort retries, which succeed at the normal price when the token fails. Logging `usage.fallback_credit.status.reason` reveals the cause.